**Planning scenario: keeping per-message effort on Sonnet and Haiku models**

A product team wants to standardize on Claude Sonnet or Claude Haiku and still use per-message effort, the beta Messages API feature that adjusts effort mid-conversation with a system message while preserving the prompt cache. Which versions qualify, and where?

The Claude API sets the starting pool. Its ten supported models are Claude Fable 5.2 and 5.1, Claude Mythos 5.2 and 5.1, Claude Opus 5.6, 5.5 and 5, Claude Sonnet 5.6 and 5.5, and Claude Haiku 5.5. That leaves the team three candidates.

Microsoft Foundry poses no obstacle. All three survive a switch from the Anthropic-hosted option to the Azure-hosted one, whose list is Claude Opus 5.5, Opus 5, Sonnet 5.6, Sonnet 5.5 and Haiku 5.5. The models that drop out in that switch are Claude Fable 5.2, Fable 5.1, Mythos 5.2, Mythos 5.1 and Opus 5.6.

AWS is narrower. Claude Sonnet 5.5 and Claude Haiku 5.5, along with Claude Opus 5, are listed only on Claude Platform on AWS, which also covers Claude Fable 5.2, Fable 5.1, Opus 5.6, Opus 5.5 and Sonnet 5.6.

Claude Sonnet 5.6 travels furthest of the three: the sole list without it is Amazon Bedrock's (as distinct from `bedrock-runtime`). Claude Fable 5.1 likewise has one gap, Microsoft Foundry (hosted on Azure), and only Claude Opus 5.5 is on every list.

Thinking settings add a condition. An effort change returns a 400 error on Claude Haiku 5.5 with `thinking: {"type": "disabled"}` and on Claude Sonnet 5.5 with `thinking: {"type": "between_tools"}`. Omit `thinking` or send `thinking: {"type": "adaptive"}` instead.